Step 2 of the math-olympiad skill's workflow, in Anthropic's anthropics/claude-plugins-official repository, launches 8-12 attempt agents in parallel. Each agent iterates internally through solve, self-improve, self-verify and correct. It stops when self-verification passes clean twice, after 5 rounds, or when the approach is fundamentally wrong. An agent that fails or times out is retried once. The skill calls this the Yang-Huang structure and says it achieves 85.7% on IMO, arguing that one-shot solving isn't enough.